**Confirming how a generated video looks**

Visual quality is something a video-making agent built on Claude should confirm after producing a video. One method is to pull still images out of the video at regular intervals so that Claude has screenshots to examine. Developers can request this inspection step by adding an instruction to the system prompt, alongside other checks such as dialog placement. The tool that the instruction names for extracting the screenshots is FFmpeg.